To keep storage costs down, the maker of a furniture-layout assistant wants only the case files in its own Amazon S3 bucket and would rather leave out the much larger conversation records.

That split isn't available. Customer-owned storage, part of Enterprise Frontier Safeguards (EFS, in beta), keeps a workspace's Sealed Safety Data in a bucket in your own cloud account, and it can send Transcripts and Safety Cases there too. Those two travel together: they land in the same bucket, and choosing one means choosing the other.

The order is check first, select second. On Claude Platform, role names that start with `anthropic-efs-<RoleDigest>-` show that the bucket can receive them. Then pick the bucket under **Safety Case and Transcript storage** on the workspace's Data retention page. Claude Platform on AWS and Claude Models on Google Cloud (Anthropic managed) each have their own EFS setup steps for that setting.